**Q: How does content get from the private repo to the public anthropics/claude-code-playground? Some sync job that fires on merge?**

No sync job is involved, because publishing to the public anthropics/claude-code-playground repository is manual. A maintainer exports from a clean checkout of the private repository's `main` branch, reviews the full diff, and then commits and pushes by hand. The maintainer follows internal instructions that are kept in the private repository. CONTRIBUTING.md also rules out automating this route: Anthropic staff are told not to add CI jobs, bots, webhooks, hooks or scheduled tasks that push to the public repository or open pull requests against it.